The last step of redeploying an older release of self-hosted Claude Managed Agents is a test session. First bring back whatever you shut down for the rollback: any port-forward and any workers that you stopped. Next, start a session and give its agent a command to run. A command that runs is the signal to restart your clients. If the command doesn't run, or one of the earlier rollback steps failed, troubleshoot the deployment instead of restarting them.